It is the end of the month and Luis, who runs a two-van plumbing company, has a feeling that several jobs were never paid for. He bills through GoHighLevel but has no clear picture of who is behind, or by how much.

The check-unpaid-invoices skill in Invoices & Payments for GoHighLevel, a MakeBox plugin for Claude, covers this. It shows who owes money in GoHighLevel by listing unpaid and overdue invoices by customer and by how late they are, with totals. Its description says to use it when someone asks who owes me, who has not paid, or which invoices are overdue or late. With the plugin added to Claude, Luis can ask "who owes me?" and get his outstanding invoices laid out by customer and lateness, along with the totals.